The pre-flight checklist in the anthropics/claude-code-playground pull request template puts trademarks, licenses and third-party material into a single checkbox. An entry (a Claude Code setup, skill or demo added to the repository) must have no trademarks in its name. Its Dependencies table must be filled in, with every license either permissive or flagged. Third-party names and assets must be cleared and listed under Third-party notices.

```markdown
- [ ] No trademarks in the entry name; Dependencies table filled in and every license permissive or flagged; third-party names and assets cleared and listed under Third-party notices
```